**Q: I need Claude Code to send my own token in the Authorization header. Which variable does that, and do I include the word "Bearer"?**

Use the `ANTHROPIC_AUTH_TOKEN` environment variable, and leave "Bearer" out. The variable supplies a custom value for the `Authorization` header, and Claude Code puts the `Bearer ` prefix in front of whatever you set. You provide only the token itself:

```bash
export ANTHROPIC_AUTH_TOKEN="your-token"
claude
```

With that setting, the header goes out as `Authorization: Bearer your-token`. Don't confuse it with `ANTHROPIC_API_KEY`, which is a separate Claude Code variable that holds an API key and travels in a different header, `X-Api-Key`.